A clean trial in a Claude API eval is one where the (case, rep) pair, a single repetition of a single case, begins in a fresh environment. Nothing from a previous trial may remain, and that covers five kinds of leftovers: files, rows, git history, environment variables and cached results. The requirement holds for every pair in the run, including repeated attempts at the same case.